A label such as `[thinking]` above Claude's reasoning summary and `[text]` above the answer helps a reader follow streamed output. When Claude Opus 5.6 thinks and summarized display is requested, the labels come in that order, because the summary block precedes the answer block:

```text
[thinking]
Compare both orders. ...
[text]
**Apply the 25% discount first, then the $15 coupon.** ...
```

The summary wording here is an illustration. A Python SDK program gets each label by reading `event.content_block.type` when the Claude API stream sends a `content_block_start` event.